**Q: Footnotes in the Pitch Agent's slide guidance are small italics, and table text runs a little larger. Correct?**

Correct. In `formatting-standards.md`, the reference for the Pitch Agent's pitch-deck skill in Anthropic's anthropics/financial-services repository, footnotes are typically 8-9 pt in italic style. Table body text is typically 9-11 pt regular, and table headers are 10-12 pt bold. The footnote and table body ranges meet at 9 pt, while the table body and header ranges overlap at 10-11 pt. All three are described as typical ranges, and the guidance is to adjust them based on the template's specifications.